Anthropic's storage of Security posture attestations covers a control's latest attestation and any comment saved with it. An attestation is a person's statement, made on the claude.ai Security posture page, of how the organization stands on a recommended control. Anthropic stores attestations even for organizations that use customer-managed encryption keys, zero data retention for Claude Code, or a HIPAA-ready Enterprise plan. None of those three arrangements exempts attestations from storage.